An agent on Claude Fable 5 that works through spreadsheets, slides and documents, or that runs multistep research, has a successor that is stronger at those jobs and also at computer use, vision, long-context retrieval and long-running agentic coding. The successor brings progress updates (`thinking.display: "updates"`), `effort` set per message, content provenance and `clear_at` system messages scoped to a turn. These additions arrived with Claude Fable 5.1 (`claude-fable-5-1`).